**Turn-scoped system messages as a replacement for injected reminders**

A turn-scoped system message is a `role: "system"` entry in `messages` with `clear_at: "next_user_message"`. The Claude API clears it once a later user message exists, so a Claude Fable 5.1 harness never needs to delete it. The feature is in beta and requires the header `mid-conversation-system-clear-at-2026-08-21`. To change instructions or tools, send a mid-conversation system message and leave `system` and `tools` as they are. Both methods keep the history append-only.

```python
# Python SDK
messages.append(
    {"role": "system", "content": "Keep edits small.", "clear_at": "next_user_message"}
)
```